An up-front eval audit is a review of an evaluation suite before its results are used to compare models, prompts or configurations on the Claude API. It pays for itself because of a pattern seen in practice: the most surprising eval results usually turn out to be bugs in the eval, not facts about the model. An hour spent auditing at the start routinely saves days of chasing phantom differences, meaning score gaps that come from the eval and not from the systems under test.